**`Managed settings document could not be parsed as a JSON object`**

This Claude Code error means that one of the managed settings documents an organization deploys is present but can't be parsed as a JSON object. Claude Code exits with code 1 at startup, naming the failed source first:

```text
<source>: Managed settings document could not be parsed as a JSON object; none of its settings are in effect. Fix or remove it.
```

A valid policy from another admin source doesn't prevent the exit. The refusal fails closed deliberately: settings that can't be parsed can't be enforced, and starting would run sessions without the organization's controls.